**Logging the tool calls that Claude makes during a Python loop**

To watch which image regions Claude asks to magnify, the Claude Cookbook zoom-tool notebook prints every tool call as the loop runs. It goes through the messages one at a time, keeps the content blocks of type `tool_use`, and reads each block's `name` and `input`:

```python
for message in runner:
    called = [block for block in message.content if block.type == "tool_use"]
    for block in called:
        print(f"[Tool] {block.name}({block.input})")
```

The `runner` object comes from the Anthropic Python SDK's beta tool runner, built as `client.beta.messages.tool_runner(model=model, max_tokens=8192, tools=[zoom], messages=messages, max_iterations=20)`.